Two situations trigger the sample code review agent in the plugin-dev AI-Assisted Agent Generation Template: a proactive review once the assistant has written or modified code, run before declaring the task done, and an explicit request from the user to review recent changes. The agent's frontmatter sets `tools: ["Read", "Grep", "Glob"]`, `color: blue` and `model: inherit`. This first worked example is `code-quality-reviewer`, stored at `agents/code-quality-reviewer.md`.